**What happens if I plan while signed in to the wrong Anthropic account?**

*I switch between a staging organization and a production one all day, and sooner or later I'll forget which login is active.*

If the provider block sets `organization_id`, the plan refuses to proceed. The Anthropic Terraform provider (beta) treats that argument as a pin: on every plan it verifies that the credentials in use belong to the named organization, and a mismatch stops the run.

```hcl
variable "organization_id" {
  type = string
}

provider "anthropic" {
  organization_id = var.organization_id
}
```

You can get the ID in two places. `ant auth status` includes it in its output, and the Claude Console shows it on the Organization settings page. Feed the staging ID to your staging configuration and the production ID to the production one.